**Q: Our team pays for a licensed pipeline database. Would asset-comps prefer that over public registries for finding competitors?**

As a starting point, yes. In its enumeration phase, the asset-comps skill from Anthropic's anthropics/life-sciences repository names licensed data, where the user has it, as the preferred starting point for pipeline and competitor data. The trial registry is still labeled the primary source, searched by indication, intervention and sponsor.

Two other tools have defined roles. ChEMBL handles target and mechanism enumeration. Web search fills gaps, with query patterns such as "[indication] discontinued program" and "[target] trial terminated" for withdrawn and failed programs, "[indication] treatment guidelines" to identify the standard of care, "[target] inhibitor pipeline" for same-target programs, and "[indication] phase 3 pipeline [current year]" for recent entrants.